More time for reflection and better feedback conversations, with less going to the writing itself, is the outcome that the venture fund Airtree reports from changing how its staff prepare self-reviews. The claim comes from Partner Jackie Vullinghs in an interview with Anthropic. The change behind it was handing the drafting context, held in Notion, to Claude Cowork through a detailed prompt.